**How to set up Claude for Financial Advisors**

Anthropic says this setup is easy and needs no help from IT.

1. **Check the plan.** The plugin runs on paid Claude plans. For Registered Investment Advisors, Anthropic recommends Enterprise, because no other plan includes audit logs and compliance controls for a regulated firm.

2. **Install the plugin.** Find Claude for Financial Advisors in the plugin directory in Claude and install it there. There is no separate app to download and no new model involved. The plugin is a bundle of skills tuned for an advisory practice, with ready-made workflows and connections to existing systems.

3. **Start the guided setup.** Send this prompt:

```
Onboard me to Claude for Financial Advisors
```

4. **Choose the tools to connect.** The guided setup walks through the connections, and you decide which ones to make. The custodian, portfolio, planning and CRM (customer relationship management) systems available are Addepar, BlackRock, Charles Schwab, Envestnet, iCapital, Orion, SS&C Black Diamond, Vanguard, Wealthbox, Wealth.com and Zocks. The plugin also works with Microsoft 365, Salesforce, Docusign and Box.

5. **Know what a connection allows.** Claude reaches only the systems that you connect, and it uses the access that you already hold in each one. Every platform remains the system of record for its own data. Anthropic does not train its models on your data by default on Team and Enterprise plans.

If your custodian or CRM is not listed yet, Anthropic asks to be told, and says the directory of connectors keeps growing.